A developer on a code-review bot set `ANTHROPIC_OPEN_TELEMETRY_TRACES_CONTENT_MODE=content` so prompts would show up in traces. After a teammate chose a tracer provider (the object that creates spans) in the client constructor, the prompts vanished.

This follows from how the Anthropic SDK resolves OpenTelemetry settings. Passing `open_telemetry` to the client overrides the `ANTHROPIC_OPEN_TELEMETRY*` environment variables as a whole, nested keys included. A nested key left out takes its default even when its variable is set, so content mode fell back to `metadata_only`. In Python, with `provider` as the teammate's provider, the fix names the key in code:

```python
client = Anthropic(
    open_telemetry={"tracer_provider": provider, "traces": {"content_mode": "content"}}
)
```

The rule also covers `openTelemetry` in TypeScript, Java and PHP, `OpenTelemetry` in C#, `option.With…()` in Go and `.open_telemetry()` in Rust.